Code that answers an agent's tool call from a self-hosted sandbox runs on the worker host, with access to whatever the sandbox can reach. In the Python SDK for Claude Managed Agents (beta), you write it as an async function with a docstring that describes the lookup:

```python
from anthropic import beta_async_tool


@beta_async_tool
async def get_ticket_state(ticket_id: str) -> str:
    """Find the current state of a support ticket by ticket ID."""
    return f"Ticket {ticket_id}: open"
```

What marks the function as a custom tool implementation for the worker is the decorator `@beta_async_tool`, which the `anthropic` package exports.